Ten more rounds is the estimate a scuba shop's developer gives for patching the scattered gaps in a Claude-powered trip and gear assistant, one topic at a time. The gaps are unrelated (fin sizing, boat departure points, wetsuit care and so on), and each costs a case or two.

One change per round is the normal rule of eval hill-climbing, the loop of editing a Claude app and re-running a fixed eval. The breadth pass breaks that rule on purpose by adding minimal coverage for every uncovered topic at once. Three reasons justify it: the dimensions are independent, the question is coverage instead of attribution (knowing which change caused which effect), and no single addition would move the score enough to measure alone.

With about a dozen such dimensions, each at <=2 failures and none covered yet, that single round covers more ground than ten serial ones.